Load testing and benchmarking is one of the traditional optimization methods in Anthropic's article "Optimize code performance quickly" (October 6, 2025). Developers build traffic simulations to establish performance baselines, implement their improvements, and then measure changes in throughput and latency under simulated production load. The article says accurate load testing needs sophisticated environment setup and realistic data generation, and that the cycle of changing code, deploying to test environments and collecting metrics extends projects across multiple sprints.